The maintainer of an open-source wrapper library for Claude keeps a reference table of every option the library exposes, with columns for status, API and data-retention eligibility. A contributor has just added a flag that makes Claude answer without reasoning first, and the last column of the new row is blank.

The flag maps to turning off thinking on the Messages API, done by setting `thinking.type` to the value that the model accepts: `"disabled"` on Claude Haiku 5.5 or `"between_tools"` on Claude Sonnet 5.5, at `high` effort or lower. This feature is eligible for zero data retention (ZDR), with one exception that belongs in the cell: restrictions apply to Covered Models.

The accurate entry therefore reads "ZDR eligible; restrictions apply to Covered Models", not a bare "yes". The other two columns say stable and Messages API only, since thinking is always on in Managed Agents.